Task lists in Zoho Projects can be retrieved by Claude in three ways: by portal with `getTaskListsByPortal`, for a project with `getAllProjectTaskLists`, or in detail with `getTaskListDetails`. Making a task list falls to `createTaskList` or `createDefaultTasklist`, and changing one falls to `updateTaskList`. These six callable tools form the task list group of the Zoho Projects plugin in the Claude marketplace, which provides 24 tools in all.